**Q: The log of my Linear × Claude Managed Agents bridge says `Linear refused to refresh the token for org …`. That means my client secret is wrong, doesn't it?**

No, a wrong secret produces a different error. In the bridge from anthropics/claude-quickstarts, that line means Linear answered `invalid_grant`, because the workspace uninstalled the app. Reinstall at `/oauth/authorize`. If the log shows `invalid_client` instead, then `LINEAR_CLIENT_SECRET` is wrong.

A third OAuth failure can appear during installation: the message "Linear rejected the install" after you approve. The server log contains Linear's response. The usual cause is that `BASE_URL`, the bridge's public URL in `.env`, doesn't match the callback URL set on the Linear app.